**I assumed Claude Managed Agents cuts a response off mid-stream the instant the session budget is used up. Correct?**

No. Enforcement is a gate before each model request: the platform checks whether the consumed list cost (usage priced at public list rates) has reached the cap, and pauses the thread if it has. A request that starts below the cap and crosses it runs to completion.

The final figure can therefore exceed the cap by at most one model request per running thread, so three running threads could each contribute one. Async tools widen that margin, because scripts and calls still open at the cap can continue and push the cost further past it. Read the budget as a bound on new work, not an exact stopping point.